**Reading a failure from the presence of events**

When a tool call fails and events exist for it, the target may be a tool of an MCP server that the API was unable to use. When a call never ran and left no event, with only an error for the agent, consider two causes: the agent invoked a tool directly instead of inside a script, or the named tool isn't in the session. These rules belong to async tools in Claude Managed Agents (beta), where calls are also a script's sole path to credentials, files, and the network.